# Exercises: Reading and Writing `open_telemetry` Settings in the Anthropic Python SDK

These exercises concern OpenTelemetry tracing of Claude API calls. Assume that `provider` is an OpenTelemetry `TracerProvider`, the object that produces spans.

**1. Which kinds of value does the client's `open_telemetry` option accept?**

*Answer:* A dict of settings, whose keys include `tracer_provider`, `traces` and `conversation_id`, or the value `False`.

**2. Create a client that uses `provider` specifically.**

*Answer:*

```python
client = Anthropic(open_telemetry={"tracer_provider": provider})
```

**3. Extend the client so that its spans record content.**

*Answer:* Add a `traces` dict and set `content_mode` inside it.

```python
client = Anthropic(
    open_telemetry={"tracer_provider": provider, "traces": {"content_mode": "content"}}
)
```

**4. Starting from the client in exercise 3, what does the option on `copy` hold?**

```python
copy = client.with_options(open_telemetry={"conversation_id": "conv_42"})
```

*Answer:* Only the settings given in that new dict. `with_options()` hands back a copy of the client, and it swaps in the new `open_telemetry` value wholesale without merging. The provider and the content mode from exercise 3 are not carried over.

**5. Fix exercise 4 so that one request has the conversation ID `conv_42` and keeps the earlier settings.**

*Answer:* Unpack the current value first, then add the new key.

```python
message = client.with_options(
    open_telemetry={**client.open_telemetry, "conversation_id": "conv_42"}
).messages.create(
    model="claude-opus-5-6",
    max_tokens=1024,
    messages=[{"role": "user", "content": "Suggest a name for a sailing club"}],
)
```

The `**client.open_telemetry` expression copies the existing settings into the replacement dict, so the request to `claude-opus-5-6` runs with the chosen provider, content recording and the conversation ID together.